Leaving `secret_store.type` (`CMA_SECRET_STORE__TYPE`) unset means that a self-hosted Claude Managed Agents server stores vault credentials in its database. Setting it names the secret manager that holds them instead: `aws_secrets_manager`, `gcp_secret_manager`, `azure_key_vault` or `hashicorp_vault`. A type also makes `secret_store.prefix` (`CMA_SECRET_STORE__PREFIX`) required. The prefix is the start of the name of every secret that the server creates.

```yaml
secret_store:
  type: aws_secrets_manager
  prefix: cma/
  region: us-east-1
```